**Choosing the words in "Working with …?"**

When Claude Code suggests a marketplace plugin below the spinner, the tip asks "Working with" followed by a subject. If the operator sets nothing, that subject is built from the plugin's name, capitalizing every hyphen-separated segment. Some plugin names read awkwardly there, so an operator can supply a phrase of up to 64 characters instead: commonly a product like `Terraform`, or a broader domain like `design`. The phrase goes in the plugin's `relevance` object in `marketplace.json`, in the optional string field `topic`.

```json
"topic": "design"
```